**Flexible templates in Agent Skills**

A flexible template is the form of the template pattern meant for Agent Skills on Claude Platform where adaptation is useful. It presents the output format as a default, uses placeholders that invite tailoring, and closes by telling Claude to adjust sections:

````markdown
## Report structure

Here is a sensible default format, but use your best judgment based on the analysis:

```markdown
# [Analysis Title]

## Executive summary
[Overview]

## Key findings
[Adapt sections based on what you discover]

## Recommendations
[Tailor to the specific context]
```

Adjust sections as needed for the specific analysis type.
````